The cost of yesterday's session review looked too high to the administrator at a podcast-hosting service. Her self-hosted Claude Managed Agents server runs agents for show notes, transcript cleanup, ad placement and internal experiments. A colleague suggests throttling the agents themselves so that there is less to review.

Risk detection, which reviews sessions by calling Claude Haiku 5.5 through the server's inference provider, offers a more direct control. An administrator can select fewer agents to review. She could keep the ad-placement agent in the selection and drop the experimental ones, which narrows what the checks cover without slowing any agent's work. After a later check finishes, the **Risk detection** page shows her the last completed check's cost, so she can compare it with the figure that worried her.